**The fallback environment after archiving**

The fallback environment is where Claude Code starts cloud sessions from the CLI, such as those created with `claude --cloud`, once the environment you saved with `/remote-env` has been archived. `/remote-env` is the terminal command that picks the default cloud environment for CLI sessions. Sessions keep starting in the fallback environment until you run that command again and pick another one.